**Plugin options and the shell in Claude Code**

A Claude Code plugin refers to a user-configured option with the placeholder `${user_config.KEY}`. Three kinds of plugin command can send their text through a shell: a hook, a monitor, and an MCP server's `headersHelper`. A shell re-parses whatever it receives, so a configured value containing `$(...)`, backticks, or `;` would execute as code. Claude Code therefore refuses to start a component whose command would pass the substituted string to a shell.

The check examines the command template, not the value. A plugin whose option has never been filled in produces the same error as one with a dangerous value. Versions before v2.1.207 behaved differently: they substituted the value into the shell command.

Each component has its own remedy.

**Hooks.** Adding an `args` array switches the hook from shell form to exec form, in which every `${user_config.KEY}` arrives as a single argument and no shell sits in between:

```json
{"command": "<executable>", "args": ["${user_config.KEY}", ...]}
```

The other option is to remove the placeholder and read the `$CLAUDE_PLUGIN_OPTION_<KEY>` environment variable from within the hook script.

**Monitors.** A monitor command cannot safely reference `${user_config.*}`. Remove the reference and let the monitor script load the value from a config file.

**`headersHelper`.** Move `${user_config.KEY}` into the MCP server's `headers` field, which isn't shell-parsed. Alternatively, read the value inside the helper script, for example from an environment variable set in the server's `"env"` block.

The wording of the error identifies the component: it opens with `Hook from plugin`, `Monitor`, or `headersHelper for MCP server`.